An online shop's inventory agent runs scripts that call a supplier's service, and those scripts get their token through an environment variable stored as a platform credential. The developer is about to move script execution to the warehouse's own servers and assumes the token will follow.

That assumption fails in Claude Managed Agents (beta). Environment variable credentials in vaults are a feature of cloud environments, the option where Anthropic runs the sandbox. Choosing a self-hosted sandbox, where a worker program on the shop's machines executes the agent's bash and file tool calls, means giving them up.

The credentials the application itself uses, such as its API key, are a separate matter and do carry over. To keep using environment variable credentials from a vault, the developer leaves these sessions in a cloud environment.